**Why workflow output doesn't fill Claude's context**

A Claude Code task that spawns dozens or hundreds of agents produces many partial results, yet those results never land in Claude's context window when the task runs as a dynamic workflow. They live in script variables, because the script executes somewhere separate from the chat. An interrupted run can also be picked up again in the same session, since each agent's result is tracked while the run progresses. Both behaviors come from the workflow runtime, which executes the orchestration script that Claude wrote in its own isolated environment.